An IP allowlist (beta) is complete when it covers every network that your servers, CI, and users connect from. For a Claude Platform or Claude Enterprise organization, that means data centers, CI systems, offices, VPNs, proxies, and the workers of any self-hosted sandboxes. Enter the public IPv4 addresses and the public IPv6 addresses of each. Listing all of them first is how you avoid locking yourself out.